Lena has a large pull request to hand over and wants a visual walkthrough from Claude Code. She has been hunting for a special command or flag that produces a web page.

She doesn't need one. Claude Code artifacts, live pages published from the session to a private claude.ai URL, come about in two ways: Claude may publish one on its own when the output suits a page, or you ask directly. Asking means naming the feature or describing the visual output in ordinary words. For her case:

```text
Make an artifact that walks through this PR with the diff annotated inline.
```

A request for a page that keeps changing during the work reads like this:

```text
Build a dashboard artifact of last week's deploy failures by service and keep it updated as you investigate.
```

Good candidates are things easier to see than to read, such as a chart or options to compare.